**`GET /v1/compliance/organizations/{organization_id}/settings` (Claude API, Compliance API)**

This endpoint returns an organization's effective settings, meaning the state enforced after all policies are applied. That state may differ from what the admin console shows as configured, and limits from a member's role are not reflected. The path parameter `organization_id` is the organization's UUID. An unknown organization, or one outside the API key's organization hierarchy, produces a 404.

```bash
curl https://api.anthropic.com/v1/compliance/organizations/$ORGANIZATION_ID/settings \
    -H 'anthropic-version: 2026-10-21' \
    -H "Authorization: Bearer $ANTHROPIC_COMPLIANCE_API_KEY"
```